The developer of a warehouse restocking agent uses Claude Platform on AWS. Some runs take far too long, and his timestamped print statements don't reveal which step is slow. He would like to inspect the runs in Amazon CloudWatch Omni.

CloudWatch Omni is one of Anthropic's partner platforms for OpenTelemetry tracing. It is used to build, observe, evaluate, and optimize agents, and it accepts Claude traces over the OpenTelemetry Protocol (OTLP). Each trace records a whole request, broken into spans, which are single steps such as a model request or a tool use.

API tracing is the option that shows each model run within a request, and it supports Claude Platform on AWS. Someone with the Admin permission turns it on by adding a destination in the Claude Console or with the Admin API.